**Our company is on Claude Enterprise. A colleague told me to generate a Console Admin API key to script member management. Is that the right credential?**

That advice fits a Claude Console organization. A Claude Enterprise (claude.ai) organization authenticates to the Admin API with an Enterprise Admin API key, which is created in claude.ai and takes the place of a Console Admin API key.

Expect a different set of endpoints too. Of the core Admin API resources, the members, invites, and organization info endpoints apply to Enterprise organizations, so member management is covered. Enterprise organizations also get endpoints of their own, including groups, custom-role reads, the Spend Limits API, and the Plugins API. If your company separately has a Claude Console organization, you can use the Admin API with that organization as well.